**In what order does the MongoDB Atlas fraud-review agent use its tools?**

*Is the agent in that Claude Managed Agents cookbook free to pick whichever tools it likes for each transaction?*

Its system prompt prescribes a fixed sequence for every transaction. First comes `get_transaction`, which reads the record. Second is `verify_mandates`, which validates the AP2 mandate chain (signature, constraints, double-spend); a failure there means an immediate reject and skips the remaining steps. Third, `hybrid_search_similar_frauds` retrieves similar cases that were already decided. Fourth, `detect_fraud_ring` runs on the sender's `account_number` to check for ring or mule patterns.

The prompt then tells the agent to weigh the precedents, the ring signal, the amount and its confidence, and to make exactly one terminal call. That call is either `escalate`, which hands the case to a human, or `record_decision`, which stores an approve or reject verdict.